**Reading what Claude reasoned about while debugging a prompt**

To see why Claude reached an answer, an engineer prints the `thinking` field of each thinking block from the Claude API and gets empty strings. On many models this is the default behavior: the block carries a signature and no words, because the display mode is `"omitted"`. Display defaults differ from one model to another. The setting that asks for readable text is `display`, placed in the `thinking` parameter with the value `"summarized"`.

```json
"display": "summarized"
```